**"Jump to this conversation" fails**

Support leads at a travel-booking site asked for a box where they paste a chat's ID and see the chats that follow it. Omar wired the pasted text straight into the start-after parameter, and the Claude Compliance API answers with a 400 `invalid_request_error`:

```text
Invalid pagination cursor for 'after_id'
```

`after_id` and `before_id` take cursors, which are opaque strings the API issues to mark a position. They should never be built from object IDs. The chat and chat message endpoints return the body above, naming the parameter, for a value they cannot decode. The Activity Feed instead echoes a value that is neither an issued cursor nor a well-formed activity ID:

```text
Invalid activity_id format: 'activity_invalid123'
```

Omar's code must copy `first_id` or `last_id` from the previous page and stop when `has_more` is `false`.